**What an entry in anthropics/claude-code-playground must keep out**

The GitHub repository anthropics/claude-code-playground collects entries, each kept in its own folder with a README that explains what it demonstrates and how it was built. Before opening a pull request for any entry, a contributor works through a pre-flight checklist stored at `_template/PREFLIGHT.md`. A short version of the list appears in the pull request template, but PREFLIGHT.md is the complete one. Its standard is strict: whenever an item cannot be answered with a clear yes, the contributor is told to "stop and ask."

The opening items of the checklist concern material that is not public. The first is about models. An entry has to be built on publicly available models only, or re-run on them, and it may neither use nor mention an unreleased model or feature. The README template, `_template/README.md`, adds that anything built before a launch must be re-run on the public model before it lands in the repository.

The second item covers internal references. Internal codenames, go-links, internal hostnames or URLs, Slack links and links to employee-only documents are all barred. The ban applies to the whole entry, and the checklist spells out where to look: code, comments, prompts, screenshots and transcripts. A codename left in a code comment breaks the rule just as one in the README would.

The third item concerns data and measurements. An entry in anthropics/claude-code-playground may contain no customer data, no internal metrics, no internal benchmarks and no evaluation results.